A wedding photographer named Tunde has a job overseas in four months. He keeps putting off buying his flight because he fears the fare will fall the week after he pays, and he wonders whether any booking aid addresses that worry.

One that claims to is GoVola, a flight search plugin in the Claude marketplace on claude.com. Its listing opens with the line: "Search for the best flight offers and get refunded if the ticket price drops even after you book". The refund depends on one stated condition, a drop in the ticket price, and GoVola's listing says it applies even once the booking has been made. That is the case Tunde is worried about. The promise is the listing's own claim about GoVola. If he wants to try the plugin, the listing carries an "Add to Claude" link.